`ThinkingConfigAdaptive`, which selects adaptive thinking in the Anthropic C# SDK, is optional for Claude Opus 5.6, Claude Sonnet 5.6 and Claude Opus 5.5. Thinking is always on for these models, so sending the class is equivalent to omitting the `Thinking` property. The request below has no `Thinking` line, and Claude Opus 5.6 still has thinking on.

```csharp
using Anthropic;
using Anthropic.Models.Messages;

AnthropicClient client = new();

var response = await client.Messages.Create(new MessageCreateParams
{
    Model = "claude-opus-5-6",
    MaxTokens = 16000,
    Messages = [new UserMessageParam { Content = "Solve: 38 * 217" }],
});
```